**Once someone enrolls in Claude Academy on a personal account, that's stuck there for good, isn't it? And our records are permanent?**

Neither is true. A member can move an enrollment from a personal account to your organization, and it then counts toward your organization. The Admin API lists current members' enrollments that count toward your organization, so the moved one becomes part of that list. The move is also one of the events reflected in the enrollment's `updated_at`.

Records can go away as well. An enrollment is deleted in two situations: the member deletes their Claude Academy data, or the member deletes their Claude account. If you keep a copy of enrollments in your own system, expect that a row you stored earlier may no longer exist.